**Why a lower-ranked Claude Code managed source is ignored**

If an MDM policy and a `managed-settings.json` file both reach a machine and most keys in the file have no effect, Claude Code is probably behaving as designed. By default it chooses one managed source according to rank and disregards lower ones, except for the cross-source keys it reads from every admin source. The `/status` command shows which source it picked and which ones it passed over. This default is the `"first-wins"` value of `managedSourcesBehavior`.